# The `EnumSchema` meta-schema in MCP SEP-1330

SEP-1330, "Elicitation Enum Schema Improvements and Standards Compliance", is a Model Context Protocol (MCP) proposal created on 2025-08-11 that has reached Final status. It reworked the schemas that describe enumerated choices offered to a user during elicitation. Its appendix contains a JSON meta-schema, meaning a schema that validates other schemas, which was put forward to replace the `EnumSchema` that the MCP specification's `schema.json` held at the time.

The meta-schema is written against JSON Schema draft-07 and declares this with `"$schema": "https://json-schema.org/draft-07/schema"`. Its top-level definition is a `oneOf` over five others:

```json
"EnumSchema": {
  "oneOf": [
    { "$ref": "#/definitions/UntitledSingleSelectEnumSchema" },
    { "$ref": "#/definitions/UntitledMultiSelectEnumSchema" },
    { "$ref": "#/definitions/TitledSingleSelectEnumSchema" },
    { "$ref": "#/definitions/TitledMultiSelectEnumSchema" },
    { "$ref": "#/definitions/LegacyEnumSchema" }
  ]
}
```

Four of these definitions were new, and they cross two questions: whether the user picks one value or several, and whether each value has a display title. The fifth, `LegacyEnumSchema`, keeps the older style. It requires `enum`, an array of strings, and `type`, fixed to `"string"`. It optionally accepts `title`, `description` and `enumNames`, another array of strings. It is also the only one of the five that does not set `additionalProperties: false`.

The proposal identified no security implications, on the grounds that it concerns only schema structure and standards compliance.

SEP-1330 is preserved as a historical record of the design as accepted. Protocol changes made after finalization do not appear in it, so implementers should take requirements from the current MCP specification and its changelog.